Don't navigate away during the few minutes after you accept Anthropic's End User License Agreement, the AWS Privacy Notice, and the AWS Customer Agreement. AWS is setting up the AWS Marketplace subscription for you and will redirect the browser when it's done. Organizations holding a private offer from Anthropic also get a prompt, as the AWS Console locates the offer and directs them to AWS Marketplace for acceptance. This waiting stage of Claude Platform on AWS sign-up is marked by the **Sign-up in progress** banner.